A written answer that used to appear with an attestation on the Security posture page in claude.ai may vanish from view without having been deleted. The page hides such earlier comments, while they stay stored, once the organization can no longer save comments. The same condition removes the comment box, and the page stops asking for an answer when someone attests to a security control. The cause is a data-handling setting that prevents saving comments; a HIPAA-ready Enterprise plan's settings can have this effect.